`output-300k-2026-03-24` is a beta header for the Message Batches API that allows up to 300k output tokens. The models that support it are Claude Opus 5.5, Claude Opus 5, Claude Sonnet 5.5, Claude Sonnet 5, Claude Haiku 5.5, Claude Opus 4.8, Claude Opus 4.7, Claude Opus 4.6, and Claude Sonnet 4.6. Claude Mythos 5 does not appear in this list of supported models.